Most turns in a spreadsheet assistant are quick formula fixes, but sometimes the user asks for a whole forecasting model. The developer, on Claude Fable 5.2, raises `output_config.effort` for those hard requests and lowers it afterward, and worries about losing prompt cache hits on a long conversation.

Per-message effort is the feature for this. Effort is the parameter that controls how deeply Claude Fable 5.2 thinks. To adjust it midway through a conversation and keep the cache hits, the app leaves `output_config.effort` the same from request to request and sends the new level in a per-message effort message, which has `role: "system"`.

Two conditions apply. Per-message effort is in beta, and not every platform offers it, so the developer should confirm that the platform serving the app supports it before moving the effort change there.